# Frequently asked questions: previewing subagents in Claude Managed Agents

Claude Managed Agents is in beta and uses the header `managed-agents-2026-04-01`. Event deltas are an opt-in feature that streams an agent's reply text as a best-effort preview before the complete, buffered `agent.message` event arrives. These answers cover multiagent sessions, where the work is spread over several session threads.

**I enabled previews on the session stream. Will I see my subagents typing?**
No. A connection previews one thread: the one it is reading. For the session-level stream that is the primary thread, and child threads' previews are never cross-posted there. Live text from a subagent requires a connection to that subagent's thread stream, with previews requested on that connection.

**What URL does that connection use?**
`GET /v1/sessions/{session_id}/threads/{thread_id}/stream`. Adding `events` to the path is a mistake. `/events/stream` exists at the session level only, and `/threads/{thread_id}/events/stream` is not an endpoint.

**Do I request previews differently there?**
The query parameter is still `event_deltas[]`, and the accepted values are still `agent.message` and `agent.thinking`. Anything else returns a 400 error. Quote the URL in a shell, or percent-encode the brackets as `%5B%5D`.

**Will my parser need new cases?**
It will not. `event_start`, which announces the upcoming event's type and `id`, and `event_delta`, which carries a text fragment, look the same on both kinds of stream.

**How do I know which thread is a subagent's?**
List the session's threads and read `parent_thread_id`. The primary thread has null in that field, and every child thread has a value. With the Python SDK:

```python
child_thread = next(
    thread
    for thread in client.beta.sessions.threads.list(session.id)
    if thread.parent_thread_id is not None
)
```

This picks the first child that the listing returns.